Suppose an agent is heading in the wrong direction and the person watching wants to stop it and then type a correction spanning several lines. In a terminal attached to the Claude Managed Agents session with `ant beta:sessions connect` (Anthropic's `ant` CLI), the interruption comes from Esc, which emits a `user.interrupt` event. Each new line in the correction is added with Ctrl+J or Alt+Enter. The finished text goes out with Enter, arriving as a `user.message` event.